Drawing up an operations overview for a board-game studio's rules-checking agent, a contractor needs to label which workload looks after the isolated containers that agents use, and where its log lives.

In self-hosted Claude Managed Agents on Kubernetes, that job belongs to the dispatcher. It manages an environment's sandboxes and runs as the `cma-dispatcher` Deployment in that environment's namespace. Its log is read per environment, with the real namespace substituted for `cma`:

```bash
kubectl -n cma logs deployment/cma-dispatcher --since=6m
```

The log matters before an upgrade from 0.16.0 or earlier, which can permanently delete the `/workspace` volumes of sessions that were deleted or lost in a restore. Every 5 minutes, the dispatcher writes lines that identify those sessions after `session_id`, so their files can be copied while the old release still runs.